Staff at a construction-equipment rental company want to sign in with their normal work accounts. Separately, the inventory service that several agents call needs to tell which agent sent each request.

Self-hosted Claude Managed Agents has an optional feature for each need, and the hosted service has neither.

Single sign-on handles the people. The server accepts tokens from your OpenID Connect identity provider and assigns roles by group, so dispatchers and developers can get different roles. The server API key keeps working alongside it.

Agent tokens handle the agents. A short-lived, signed token is sent with an agent's MCP calls. If the inventory service is exposed over MCP, it can use that token to verify which agent is calling.